**The Console shows "Delete app" after I archived a service account**

*Someone cleaned up service accounts and archived our Linked billing operator. The Claude Console now says it no longer exists and offers a **Delete app** button. Is the app dead?*

You don't need to delete it. The message and button appear when the operator service account, the account that bills your linked customers, is archived, but the app can be recovered.

The outage is real in the meantime. In the Linked billing beta on the Claude API, nothing can bill as your app until it has a new operator service account. Until then, `auth.claude.com` also refuses every code exchange, the last step of linking, where your back end trades a one-time code for a connection.